**Design note: gateways between an agent harness and the Claude API under preserved thinking**

*Setting.* An agent on Claude Fable 5.2 reaches the Claude API through an internal gateway. The model uses preserved thinking: a `thinking` block stays valid only while the system prompt, tools and earlier messages match what produced it. We plan to measure breaks with the Python probe `drop_block_probe.py`, whose self-test replays a freshly minted block once unchanged and once with the first user message edited.

*Decision.* The self-test travels the route that production traffic takes, gateway included. A direct call from a laptop would describe a different path.

*Reasons.* An intermediary can spoil the measurement in two directions.

- **It can remove the controls.** A gateway or proxy may discard the `anthropic-beta` header or the `block_binding` field. The edited replay then comes back with nothing dropped, and the probe prints `NOT WIRED` and exits with status 1. That verdict says the check is not running for the request, so no later number would mean anything.
- **It can alter the history.** If the unchanged replay reports a dropped block, a proxy, an SDK middleware or a serializer on the path is already editing the conversation.

*Handling `NOT WIRED`.* The gateway is only one suspect. A wrong model id, a platform that lacks the controls, a missing beta header or a misspelled field produce the same outcome, and each must be ruled out.

*Stop rule.* Either result halts further replays. A drop on the unchanged replay is written up as finding number one, and both responses go into the report.